**Q: I want a subagent to read failures from my Claude app's eval and suggest the next fix. What goes in its prompt?**

In eval hill-climbing this subagent is called the analyzer. Give it:

- the current artifact being iterated on, such as the system prompt;
- the train-split rows of `results.jsonl`, with each case's full `grade` dict, and the matching transcripts;
- this round's target metric, and whether higher or lower is better;
- the guardrail metrics that must not regress;
- the off-limits list of things it may not change;
- the noise floor on the target metric, meaning roughly how much it varies by chance.

The train split is the set of cases open for study. Close the prompt with the prohibition "Do not reference test cases," which protects the held-out set.